Sam is building an MCP server for a property management company. It accepts any token whose signature checks out, then sends that same token along to the tenant records service. It works in testing, and he wonders if anything is wrong with it.

Two things are, according to the auth reference of the `build-mcp-server` skill in Anthropic's mcp-server-dev plugin. The MCP spec makes token audience validation (RFC 8707) a MUST: the server has to check that a bearer token was minted for this server. A token issued for `api.other-service.com` must be rejected even if its signature checks out.

Token passthrough, meaning accepting a token and then forwarding it upstream, is also explicitly forbidden. Sam adds the audience check and stops forwarding. Since his server still needs to call the records service, it has to exchange the token or use its own credentials.